# Worked example: a first session with Claude for Outlook

Priya is a consultant whose company is on a Claude Team plan. Her admin has deployed the Claude for Outlook add-in, and she uses Outlook on the web.

She opens an email, selects the Claude button, and signs in with her Claude credentials. To keep the button handy, she selects More apps on the ribbon, right-clicks Claude, and chooses Pin. That command only fixes the button to the ribbon and the action bar. Holding the Claude pane open between emails takes a separate control, so she also selects the pin icon at the top of the pane.

Her first request is a summary of one long client thread. While Claude works, she clicks over to a different message. A pinned pane stays open, but Claude may act on the email she moved to, so she reads the summary to confirm it covers the client thread. For later single-email requests she stays put until Claude is done.

Next she asks Claude to triage her unread mail, and midway through she starts a reply to a colleague. Opening a draft, whether a reply, forward, or new email, can stop Claude, and here it does. Claude is not open beside the draft, so she selects the Claude button there and pins the pane again.

Her latest chat comes back, as it usually does, but the end of it is missing. Claude will not resume unprompted. Priya looks through her inbox to see which emails were already moved or flagged, and then sends the triage request a second time.